After a reorganization of cloud accounts, a bowling league's match-recap writer starts failing with HTTP 403. The developer spends an hour editing the prompt and the message format, and the error never changes. The app calls Claude Models on Google Cloud (Anthropic managed), the Claude API reached through a Google Cloud project.

Work on this offering is split between two parties. Google Cloud handles access: its gateway at `claude.googleapis.com` first checks the caller's Google Cloud credentials, then checks that the caller holds the IAM permission the request needs. Only then does it forward the request to Anthropic, which validates it.

When the IAM permission is missing, Google Cloud itself returns the 403, before the forwarding step. Rewriting the request body doesn't address that case. The fix is to grant the calling identity an IAM role that includes the needed permission.